**"Granted by Anthropic and managed centrally. These grants are read-only."**

This message on a role in Claude Enterprise means that Anthropic created the role, which it does for some of the programs (also called grants) that it issues. The organization can't change that role's grants. It can assign its groups to the role, which gives those groups access to the program. Other programs come without an Anthropic-created role, and the organization adds the grant to a role of its own.